**Update Bundle Plugins is a full replacement**

Update Bundle Plugins overwrites a Bundle's whole plugin list in the Claude Tag API (beta, Claude Enterprise organizations only). Its JSON body accepts `plugin_ids` alone, and any other field returns `400`. A list of IDs replaces the current list, ignoring repeats and removing each plugin you left out. An empty list or `null` clears everything:

```json
{"plugin_ids": null}
```

Leaving the field out changes nothing. Check the list before sending, because a removed plugin can't always be added back.